Contributions to a SEP-IRA or Solo 401(k) can reduce taxable income and significantly change a tax estimate, which makes them worth mentioning to a business owner. Claude is told to raise them as something the accountant may recommend and to avoid directives like "You should use a SEP-IRA." This division of roles, in which options are surfaced by the skill and advice comes from the accountant, is the tax advice boundary of tax-season-organizer, a skill in Anthropic's small-business plugin.